# Design note: how far the auto mode classifier trusts `classifierContext`

In Claude Code v2.1.236 or later, a `PostToolUse` hook can return `classifierContext`, a short note about a tool call's result. The recipient is the auto mode classifier, which uses it when reviewing later actions; the note is not addressed to Claude. A typical value is `"This query ran against the staging database, not production."`

**The weight depends on where the hook lives.**

For hooks from settings files, plugins, skills and agent frontmatter, the note counts as unverified, application-provided context. It never establishes user intent. A claim that the user approved or requested something is checked against the user's own messages in the conversation.

An application that embeds Claude Code can register the hook as an in-process Agent SDK TypeScript callback. If that callback returns the note during the live session, the classifier may weigh a relayed user statement as user intent. The statement can meet a consent requirement that the classifier would accept from a user's message, but it never lifts a block that the user's own message couldn't lift. The note becomes unverified when it is restored after a session resumes, or when hooks of both kinds annotate the same call.

**Delivery limits.** Notes for one call share a 2,000-character cap across every responding hook, and the excess is truncated. Background hooks have the field ignored, since their response arrives after the result is recorded. Notes on some read-only tools, including `Read`, `Grep` and `Glob`, are discarded.

**Content rule.** The classifier takes the text as coming from the hosting application, so keep out untrusted tool output and third-party text. Write one short assertion about that call, not unrelated messages or an event stream.